**Realistic inputs are scarce in my domain, and I doubt I'll reach fifty. Does that rule out optimizing my Claude app against an eval?**

No. An eval meant for hill-climbing, the practice of improving an app iteratively against its score, can reach the same resolution in two ways. One is fifty or more inputs with a random held-out slice, a portion of cases set aside. The other is fewer inputs with more repetitions of each. Both work because a pass rate's noise floor is about `1/sqrt(n·reps)`, for `n` cases run `reps` times: 50 cases × 2 reps and 25 cases × 4 reps each give roughly ±10 points. Choose the route before you start, and keep at least fifteen inputs.